An operations analyst at a game studio, Olu, keeps a hand-typed spreadsheet of teammates in the studio's Anthropic organization. He would like to fill each row from live data and needs to know which columns a lookup could supply.

The Claude API's Get User endpoint, `GET /v1/organizations/users/{user_id}`, retrieves a member by user ID. Its example response with status 200 shows six fields: `id`, `added_at`, `email`, `name`, `role` and `type`.

```json
{
  "id": "user_01WxYzAbCdEfGhJkMnPqRsTu",
  "added_at": "2024-10-30T23:58:27.427722Z",
  "email": "user@example.com",
  "name": "Jane Doe",
  "role": "admin",
  "type": "user"
}
```

Working from that example, Olu maps `name` and `email` to his contact columns and gives `role` and `added_at` columns of their own. He keeps `id` as the key for each row, since the user ID is what the request path takes when he refreshes a row later.